After a market-research team moves its self-hosted Claude Managed Agents server behind a company model gateway, long sessions seem to lose the thread of earlier reasoning. The logs show no errors.

The setting to check is `inference.thinking_binding`, which decides whether the server sends the `thinking.block_binding` field and the `thinking-binding-controls-2026-08-01` beta. It defaults to `false` with the `gateway` provider. Where it is off or unavailable, models that omit thinking text by default lose their earlier reasoning, and no error is raised.

If the gateway uses `format: anthropic-messages` and forwards both the field and the beta, the team should turn it on:

```yaml
inference:
  thinking_binding: true
```

The opposite case also occurs. When turns fail because a provider or gateway refuses the field or the beta, the setting should be turned off. Some refusals don't fail the turn, because the server resends the call without the field and the beta.